**`POST /v1/organizations/plugin_marketplaces/{marketplace_id}`**

`POST /v1/organizations/plugin_marketplaces/{marketplace_id}` updates the default installation setting of a plugin marketplace owned by a Claude Enterprise organization. This Plugins API endpoint has exactly one updatable field, `default_installation_preference`, and the request must include it. The response is the marketplace object. An Enterprise Admin API key with the `write:plugins` scope is required. The Python SDK calls it with `update`:

```python
client = anthropic.Anthropic()

marketplace = client.organization.plugin_marketplaces.update(
    "marketplace_01Lp8uM5qS1yG6tV3aW4kQ7r",
    default_installation_preference="available",
)
```